Order updates, customer support and follow-up after a purchase are three moments when an online store may message buyers over WhatsApp Business. Drafting consent-aware ecommerce workflows for those moments is the task of one skill in Automations.app's WhatsApp Business Skills plugin, listed in the Claude marketplace. That skill goes by the identifier `whatsapp-commerce-journeys`.